**Q: We've expanded into a new jurisdiction. If I update that through the corporate-legal plugin's customize command, it only affects corporate-legal, correct?**

No, it reaches further. Jurisdictions are part of the shared profile, along with company name, industry, practice setting and stage. The `/corporate-legal:customize` skill in Anthropic's anthropics/claude-for-legal repository writes changes to those fields to a file shared across all 12 claude-for-legal plugins:

```
~/.claude/plugins/config/claude-for-legal/company-profile.md
```

The skill tells Claude to point this out when making such a change, using this note:

> This change affects all 12 plugins — any plugin that reads your jurisdiction footprint now sees [new value].